Developers who want implementation details for refreshing OAuth tokens in a Zoom integration are sent to four official sample repositories from Zoom:

- https://github.com/zoom/oauth-sample-app
- https://github.com/zoom/server-to-server-oauth-token
- https://github.com/zoom/server-to-server-oauth-starter-api
- https://github.com/zoom/user-level-oauth-starter

That list, together with a pointer to the concept page at `../concepts/oauth-flows.md`, is all that the Token Refresh example offers, since it includes no code. The example is found at `partner-built/zoom-plugin/skills/oauth/examples/token-refresh.md`, inside the OAuth skill of the partner-built Zoom plugin for Claude in the GitHub repository anthropics/knowledge-work-plugins.